Order care in a shopping agent built on anthropics/commerce-agents relies on `get_orders`, `get_order_status` and `search_policies`, shown through `present_order_status` and `present_guide`; that flow is named `customer-care`. Memory across sessions relies on `save_memory` and `recall_memories` working over a `MemoryStore`, with no presentation tool at all, and goes by `memory-personalization`. Planning needs a single read tool, `search_products`, plus `present_plan` and `present_guide` for display, and its flow name is `planning-goals`.